Filtering still works, but labeling does not. A developer at a translation-memory tool asks Claude Platform's Admin API for rate limits of one group type and gets the expected rows, yet the column that names the type is blank. He wonders how a name can be valid and missing at once.

On API version `2026-10-21`, which newer SDK and CLI releases send by default, `group_type` survives as a query parameter and disappears as a response field. A Python call such as `client.beta.organization.rate_limits.list(group_type=...)` needs no change. The response nests the value as `group.type`, and no error reports the missing old field:

```python
kind = limit["group"]["type"]   # parsed JSON; was limit["group_type"]
```

The new shape applies to organization rate limit lists, workspace rate limit lists and the response returned when setting a workspace's limits.